Before sending a product email, a growth marketer asks what proof she needs for three numbers in the draft. Each is what the marketing-claims-review skill in Anthropic's claude-for-legal product-legal plugin calls a specific factual claim: measurable, specific, and something a reasonable person might rely on.

The skill pairs each of its examples with the substantiation, meaning supporting evidence, to look for. "50% faster than [competitor]" calls for benchmark data, a disclosed methodology and a date. "Saves 5 hours per week" calls for a study or customer data with a disclosed sample. "Trusted by 10,000 companies" calls for an actual count, and the skill is precise that this means companies that *currently* trust the product, not cumulative signups. A total that adds up every account ever opened would therefore not support that line.